Two release archives sit on the desk of an operator at a freight-insurance quoting service: the newer one that is running now and the older one she wants back. She unpacks the older archive to look for downgrade instructions, assuming the destination holds them.

She has the wrong one. Her deployment is self-hosted Claude Managed Agents with workload authorization grants (WAG), the beta feature through which the server gets an OAuth access token for each agent that calls a protected MCP server. The full steps for rolling back an upgrade are in the documentation inside the archive of the release being left, not the release being returned to. She should follow the newer archive.

One task comes before the rollback itself. She saves the API's record of each active `wag` vault credential, using a caller that can read every vault, such as an `admin`.